**`error.details.error_code` separates two activation 400s**

`error.details.error_code` tells you which kind of 400 error the Admin API's External Storage activate request returned for a Google Cloud Storage bucket. That request checks your customer-owned storage setup in Enterprise Frontier Safeguards (beta).

- **Set to `storage_verification_failed`:** a check failed. Do what each `message` in `error.details.failed_checks` says.
- **Absent:** Anthropic refused the bucket's region, project number, or bucket name. The error's own `message` gives the instructions.